**Q: I added a few products a week or two ago and they're selling nicely so far. Can the inventory planner in Anthropic's small-business plugin project that out so I have a solid monthly rate?**

Not yet. One of the core numbers in the inventory-planner skill is 28-day velocity, which is units sold in the last 28 days ÷ 28. Under the skill's rules, an item with under 28 days of sales history has no reliable 28-day velocity.

For those items, the skill tells Claude to say "not enough history" rather than annualize a single week of sales. The notice is given by SKU, the identifier for each individual product, so the owner can see which of the new items lack the history.